**Q: Our orders, inventory and routings all live in different exports, and honestly I spend half my week stitching them together. Can Claude for Manufacturing pull them into one place, and what does it cover?**

A: The data-consolidate skill in the Claude for Manufacturing plugin does this job. It joins a plant's scheduled exports and its connector data into one working dataset. The data it covers includes ERP (enterprise resource planning) items from NetSuite or Infor M3, sales orders, production work orders, purchase orders, inventory and routings. Since the skill takes both kinds of input, records that arrive as scheduled export files end up in the same dataset as records that come through a connector.